`updated_at`, the time of a local session's last retained inference call, is only a lower bound on the Claude Compliance API's list endpoint, `GET /v1/compliance/apps/sessions/local`. For a session still active at a page boundary or at the upper end of a `created_at` window, it can momentarily lag the true last activity. Retrieving the session or its messages reflects the exact latest retained call. The exception is a `truncated` session, one with more than 100,000 inference calls, where `updated_at` remains only a lower bound.